A game studio writes character dialogue with a Ruby tool that calls Claude Opus 5. The tool sends `thinking: { type: "disabled" }` to turn reasoning off, and this has worked for weeks. Hoping for better lines, a developer raises the effort level, set through `output_config.effort`, to `max`. The Claude API now answers with a 400.

The two settings conflict on this model. Claude Opus 5 accepts `{ type: "disabled" }` only when effort is `high` or lower, and pairing it with `xhigh` or `max` returns a 400. The earlier requests passed because Claude Opus 5 defaults to `high`.

He has two valid choices in the Anthropic Ruby SDK. He can keep thinking disabled and hold effort at `high` or below. Or he can keep `max` and remove the `thinking:` argument, which on Claude Opus 5 runs adaptive thinking.